When repeated Claude API calls seem to get no benefit from caching, look at what changes from call to call. Earlier messages may be rewritten, cut down or shuffled, and the same can happen to `system` or `tools`. The other possibility to rule out is simpler: the requests may have no cache breakpoint. These two questions, whether a breakpoint exists and whether earlier content stays untouched, are the checks for prompt caching that isn't working in a loop.